Recovery from `agent_archived_error`, the error that pauses a Claude Managed Agents (beta) scheduled deployment when a subagent has been archived, follows a fixed order:

1. Update the agent so that the archived subagent is removed or replaced.
2. Update the deployment, passing the same agent ID in `agent`.
3. Unpause the deployment, for example with `client.beta.deployments.unpause(id)` in Python.

Step 2 matters because a deployment keeps its agent version when the agent changes. That update moves the deployment to the agent's latest version.